Guests at a museum ask an audio-guide app about a painting, then wait on a blank caption panel until the agent's whole reply is ready. Live previews in Claude Managed Agents let the Go backend show a message while it is still being written. Two pieces are needed in the Anthropic Go SDK: a stream opened with `EventDeltas` requesting `agent.message` fragments, and an accumulator.

```go
stream := client.Beta.Sessions.Events.StreamEvents(ctx, session.ID, anthropic.BetaSessionEventStreamParams{
    EventDeltas: []anthropic.BetaManagedAgentsDeltaType{"agent.message"},
})
defer stream.Close()

var acc anthropic.BetaManagedAgentsEventAccumulator
for stream.Next() {
    event := stream.Current()
    acc.Accumulate(event)
    if event.Type == "event_delta" {
        fmt.Println(acc.AgentMessageText(event.EventID))
    }
}
if err := stream.Err(); err != nil {
    panic(err)
}
```

A delta is one fragment of a message. The SDK assembles the deltas, so the backend does no joining of its own. The accumulator is declared with a plain `var` and receives every event.